The first request from a youth-league scheduling app comes back with a 400 error. Its developer had reused a match-report description written for another validator, with a nested venue record, and expected `claude-opus-5-6` to fill it in.

Claude's structured outputs make a response follow a JSON schema, but a raw schema needs two preparations before it goes into `output_config.format`. First, remove any JSON Schema features that structured outputs don't support, because an unsupported feature returns a 400 error. Second, set `additionalProperties` to `false` on every object. "Every" includes nested objects, so the venue needs it as well as the top level:

```json
{
  "type": "object",
  "properties": {
    "home_team": {"type": "string"},
    "venue": {
      "type": "object",
      "properties": {"city": {"type": "string"}},
      "required": ["city"],
      "additionalProperties": false
    }
  },
  "required": ["home_team", "venue"],
  "additionalProperties": false
}
```